The tool-use protocol of the Claude API consists of five pieces. `tool_use` blocks carry a requested call, with the tool name, a unique `id` and the structured `input`. `tool_result` blocks carry the tool's output back. `tool_use_id` matching links each result to the call it answers. `stop_reason` checking tells the application whether a tool call is pending, signaled by the value `"tool_use"`. `is_error` signaling marks a result as a failure when set to `true`.